Two constraints point to the same answer when you connect Claude to a Model Context Protocol (MCP) server. Is a public endpoint for the server off the table? Is inbound traffic from Anthropic's IP addresses something you can't permit? Those are the cases that MCP tunnels are designed for, on Claude Platform (research preview) and in Claude Enterprise. A server that the internet can already reach belongs in a different category and should get a direct connection.